**Q: I want an AI app to actually do things through my MCP server, like write a file or hit our API. What do I expose?**

Expose tools. In the Model Context Protocol (MCP), tools are a server primitive made of executable functions that AI applications can invoke to perform actions. File operations, API calls and database queries are typical examples, so both of your cases fit.

The method for executing a tool is `tools/call`. A client finds out what your server offers with `tools/list`, provides those tools to a model, and sends `tools/call` for the ones the model calls. Of the three core server primitives, tools are the one with an execution method; resources and prompts have retrieval methods, `resources/read` and `prompts/get`.